Microsoft Learn is a plugin listed in the Claude marketplace at claude.com/marketplace/plugins/microsoft-learn. Its listing carries an "Add to Claude" link, through which the plugin can be added to Claude. The listing sums up its purpose in one line: "Search trusted Microsoft docs to power your development." The plugin is therefore aimed at development work that relies on Microsoft's documentation.